**What order do the EFS key steps go in?**

*First time doing bring-your-own-key for Claude on Google Cloud. I see KMS commands, IAM commands and Anthropic calls, and I've lost the thread.*

For Enterprise Frontier Safeguards (EFS, in beta), a platform's optional key takes four steps:

1. Create a key ring and a key in Cloud KMS.
2. Grant the EFS key service access to the key, for each region it serves.
3. Register the key with Anthropic (`client.organization.external_keys.create` in the Python SDK) and save the returned ID, which starts with `ekey_`.
4. Pass that ID per region to the data controls API, along with your buckets.

Steps 3 and 4 need an admin access token from the `ant` CLI. Disabling the key later stops end customers' requests.